**Leave a running conversation's configuration alone**

The prompt cache of an ongoing Claude API conversation can restart when the tools change or when content that was already sent is edited. A developer who has prepared a shorter system prompt or a reduced tool list should therefore hold it until the conversation ends and apply it to the next one. This timing rule covers the input-token reductions, because they edit the request's `system` or `tools`.